Strict tool use, the Claude API option (`strict: true`) that makes Claude's tool inputs follow a JSON Schema, does not retain prompts or responses beyond the API response. Two exceptions exist. A model's own data retention requirements may apply, and content may be retained where that is needed to comply with law or to combat misuse. Tool schemas are handled differently, since they are cached for up to 24 hours since last use.